**Surely a really faithful recap won't upset anything? Ours captures every decision from the early messages, and we leave the latest turns alone.**

Accuracy doesn't help. Claude models with preserved thinking, such as Claude Fable 5.1, run a prefix check that tests each returned thinking block against the conversation that produced it. The thinking in your latest turns came after the original messages. When your code swaps those messages for a recap it wrote, the conversation in front of that thinking is a different one, and the check fails. The rule applies in every place the prefix check runs, whether or not you use on-demand compaction. The check can accept the swap when the Claude API writes the summary through compaction, which is in beta.